A credential, an API version and a body format are what the headers convey in Anthropic's sample `curl` call to `https://api.anthropic.com/v1/messages` with an `ant` CLI login. The CLI's access token is sent through `Authorization: Bearer`. The version value `2026-10-21` is sent through `anthropic-version`. The JSON format is declared by giving `content-type` the value `application/json`.

```bash
-H "Authorization: Bearer $(ant auth print-credentials --access-token)" \
-H "anthropic-version: 2026-10-21" \
-H "content-type: application/json"
```